**Review comments on a draft Claude Enterprise rollout plan**

An admin circulated this outline for review:

> 1. Access security: IP allowlisting.
> 2. Training: one kickoff session for the whole company.
> 3. Unified Claude experience: no reading assigned yet.
> 4. Decisions: discussed in meetings, not written down.

**On item 1.** IP allowlisting restricts access to Claude, but it is one of three access-security controls that the Help Center documents for admins of a Claude organization. The others are tenant restrictions and session security settings. Please read "Enforce tenant restrictions" and "Configure session security settings" alongside "Restrict access with IP allowlisting," and state in the plan what was chosen for each.

**On item 2.** A single kickoff covers only part of what Claude Academy recommends for structured training. The recommended sequence has kickoff sessions, role-specific workshops, and office hours, and it applies to each cohort, meaning each group being onboarded. The draft needs the two missing formats and a sequence per cohort.

**On item 3.** Enterprise organizations can set up and manage the new unified Claude experience, and three resources cover it. The Help Center article is "Set up and manage the new unified Claude experience for your Enterprise organization." The two guides are "The unified Claude experience: what admins need to know" and "Claude Cowork and unified Claude security best practices." Assign these to named readers.

**On item 4.** Claude Academy has a self-paced course for admins on the five decisions that shape a Claude Enterprise rollout. The course also covers recording those decisions in a rollout plan, which is the part this draft lacks. Take the course and add the five decisions to the next version.